Each new issue from a comic book publisher has to be entered, field by field, on several distributors' web forms. A developer automated the job with Claude Fable 5.2 on the Claude API, and now two sister imprints want copies: one on Amazon Bedrock, one on Microsoft Foundry (hosted on Azure).

The automation runs on the browser and computer use SDK toolsets, a beta feature of the Python and TypeScript SDKs through which Claude operates a browser or desktop. Claude Fable 5.1 and Claude Fable 5 support the toolsets on every supported platform except Microsoft Foundry (hosted on Azure). Claude Fable 5.2 is missing from both Azure-hosted Foundry and Amazon Bedrock.

The Bedrock imprint can stay in the family with Claude Fable 5.1 or 5. The Azure-hosted imprint has no Claude Fable option for the toolsets and needs another model, such as Claude Sonnet 5.6.